Timing the arrival of the first visible text from Claude means watching the response as it streams in. A clock starts just before the request, and the measurement, time-to-first-token, is taken when a chunk passes `text.strip()`, which skips whitespace-only chunks. In the Claude Cookbook's speculative prompt caching notebook (May 15, 2025), the Anthropic Python SDK delivers those chunks through `stream.text_stream`, on a stream that an `AsyncAnthropic` client opens with `client.messages.stream`.

```python
start_time = time.time()
async with client.messages.stream(
    messages=[full_message],  # context plus question
    model="claude-sonnet-5-5",
    max_tokens=4096,
) as stream:
    async for text in stream.text_stream:
        if text.strip():
            print(f"Time to first token: {time.time() - start_time:.2f} seconds")
            break
```